Different parts of a brief call for different materials. A chronology, key documents and deposition cites feed the statement of facts, which tells the client's story cited to the record. Procedural posture determines the standard of review, the bar the court applies. The issue, authorities and facts go into the argument, where the legal case is made. What the client wants shapes the conclusion, which asks for relief. This mapping is the first workflow step of brief-section-drafter, a skill in Anthropic's claude-for-legal repository.